`com.anthropic:anthropic-java` and `com.anthropic:anthropic-java-bedrock`, both at version 3.27.0, are the two dependencies that a Java project declares in Gradle or Maven to call Claude in Amazon Bedrock (`bedrock-mantle`). In Gradle they look like this:

```kotlin
implementation("com.anthropic:anthropic-java:3.27.0")
implementation("com.anthropic:anthropic-java-bedrock:3.27.0")
```

PHP projects run `composer require anthropic-ai/sdk aws/aws-sdk-php`. Ruby projects run `bundle add anthropic` and `bundle add aws-sdk-core`. Rust projects run `cargo add anthropic --features bedrock` and `cargo add tokio --features macros,rt-multi-thread`.